**What authenticates Terraform when the block names no Claude credential?**

A block with only an organization pin leaves the Anthropic Terraform provider to find a credential elsewhere:

```hcl
provider "anthropic" {
  organization_id = "00000000-0000-0000-0000-000000000000"
}
```

Had it contained `profile`, `api_key` or `auth_token`, that argument would have been used before anything else. Without one, the provider moves through the environment: `ANTHROPIC_API_KEY`, `ANTHROPIC_AUTH_TOKEN`, `ANTHROPIC_PROFILE`, and the federation environment variables, taking the first that is present. If all of those are missing too, one fallback remains, and that is the active profile.